Setting up Salesforce in Claude begins with an owner of the Claude organization. That owner adds the Salesforce connector first and adds the plugin after it. Sign-in is handled person by person: each user of the plugin signs in with their own Salesforce account.